**A blocked request whose identifier went missing**

An AI security server for Inference hooks (Claude Enterprise only) returns this verdict to Anthropic with HTTP 200:

```json
{
  "action": "deny",
  "reference_id": "scan 42"
}
```

The space in the identifier falls outside the permitted set `[A-Za-z0-9._:/-]`, so the value is discarded without any notice, yet the request is rejected as intended. An explanation longer than 500 characters in `deny_reason` would likewise be shortened rather than void the decision. Formatting problems in `deny_reason` or `reference_id` never cause Anthropic to discard a deny, because the `action` is still honored.